Kwame organises trade conferences and wants two things from an agent: a short written recap of each day's registrations and a slide deck for sponsors. He isn't sure where those files would turn up or whether slides are even possible.

Q4, "Outputs", in the founder interview of Anthropic's launch-your-agent skill asks "What artifact comes out, and where does it need to land?" and maps the answer to Claude Managed Agents features. For Markdown, text or JSON reports, the default is that the agent writes them to `/mnt/session/outputs/` and they are fetched through the Files API. His daily recap fits that default.

Richer formats map to Anthropic skills attached to the agent: `xlsx` for spreadsheets, `pptx` for decks, `docx` for documents and `pdf` for PDFs. The sponsor deck calls for `pptx`.